A ticket classifier on the Claude Messages API sends identical instructions followed by a new ticket each time. Letting the system pick the cache point fails here: automatic caching, enabled as shown below at the top level of the request, selects the last cacheable block, and that block is the ticket that differs on every call.

```json
{ "cache_control": { "type": "ephemeral" } }
```

Setting the same field directly on the final block of the instructions makes the fixed prefix readable from cache for all later requests. A field placed on a block that way is an explicit cache breakpoint.